# Comparing How the Enterprise-Search `search` Skill Queries Each Source

Anthropic's enterprise-search plugin, in the repository anthropics/knowledge-work-plugins, includes a `search` skill that refers to tool categories by placeholders beginning with `~~`. Before searching, Claude is told to inspect the available tool list to see which MCP sources (tools added through MCP settings) are connected. Six categories are named as common, and any other MCP-connected service works too. With none connected, Claude is to ask the user to connect at least one in their MCP settings.

Each connected source receives its own sub-query in that source's native search syntax. The filters in the table are ones a user can type into a query.

| Source | How the sub-query is built |
|---|---|
| `~~chat` | `from:` maps to sender, `in:` to channel or room, dates to time-range filters |
| `~~email` | `from:` maps to sender, dates to time-range filters, `type:` to attachment filters or subject-line searches |
| `~~cloud storage` | File query syntax: name contains, full text contains, modified date, file type; names and content both considered |
| `~~project tracker` | Task text search with assignee, date and project filters |
| `~~CRM` | Search across Account, Contact, Opportunity and other relevant objects |
| `~~knowledge base` | Semantic search for conceptual questions, keyword search for exact matches |

Chat and knowledge base sources share a split between two search modes. Keyword search is for exact matches in both. Semantic search, which matches on meaning, is run in chat through natural-language queries when appropriate, while in a knowledge base it is reserved for conceptual questions.

Chat and email treat `from:` and dates alike. They differ in the additional filter each one's guidance maps: `in:` for chat and `type:` for email.